**A travel assistant suddenly forgets the whole trip**

Halfway through planning an itinerary, a travel assistant loses every detail of the trip. The logs show no errors. The app uses Claude API message threads with threshold compaction (beta, the `compact_20260112` edit), and whenever a response includes a `compaction` block, which normally holds the conversation summary, it starts a fresh thread from that block.

This time the block's `content` was `null`: no summary had been written. The API ignores such a block without returning an error, so the new thread held none of the conversation. Only with the `compact-2026-09-04` beta header does that request fail visibly, with a 400 error.

Check `content` before creating the thread, and never start one from a `null` block. Resend the same request, write your own summary if no async tool call is running, or send the full conversation without `thread`.